# Annotated transcript: four turns with a garden center assistant

A garden center's assistant runs on the Claude API with one custom tool, `check_stock`, which reports inventory and requires a `store` parameter. The request leaves `tool_choice` unset, so the default `{"type": "auto"}` applies and Claude decides afresh on every turn whether to call the tool or just reply.

**Turn 1: "Do ferns produce seeds?"** Claude replies in text. Stable knowledge gets a direct answer under `auto`, as do creative tasks and conversational turns.

**Turn 2: "Does the Riverside store have peat-free compost?"** Claude calls `check_stock`. Both conditions for a call are met: the request maps to what the tool's description says it does, and the answer is not yet in context.

**Turn 3: "Sorry, how many bags was that?"** The count came back in turn 2, so it is already in context and Claude repeats it without another call.

**Turn 4, in a new conversation: "Any tomato seedlings left?"** No store is named, and the outcome depends on the model. Claude Opus is much more likely to spot the missing required parameter and ask for it. Claude Sonnet might ask too, especially if prompted to think before it outputs a tool request, but it might instead infer a reasonable value. Neither result is guaranteed, particularly with more ambiguous prompts and less capable models.

**Notes for the maintainer.** To hold triggering at a conservative level, the system prompt can include "Use your judgment about whether to call a tool or respond directly." If a server tool (one that Anthropic runs) is added later, remember that each one has its own trigger boundary.